`platform = "bedrock"` points Anthropic's Terraform provider (beta) at Claude Managed Agents on Amazon Bedrock, where only the Bedrock resource types may be used. An agent is `anthropic_beta_bedrock_agent`, a memory store is `anthropic_beta_bedrock_memory_store` and a memory is `anthropic_beta_bedrock_memory`.

```hcl
provider "anthropic" {
  platform       = "bedrock"
  aws_region     = var.aws_region
  aws_account_id = var.aws_account_id
}
```

The block omits `organization_id`. Run Terraform as an IAM role, not an IAM user, and unset `AWS_BEARER_TOKEN_BEDROCK`, which otherwise stops the provider.